**Giving customers a way to start Linked billing approval**

Customers need an entry point in your product before they can approve your app and have Claude API requests billed to their own Claude organization. The place for it is wherever they already manage integrations or billing. You don't have to design it yourself, because the logo, colors, and HTML are supplied for copying. In Claude Platform's Linked billing beta, this entry point is the button named "Link your Claude organization".